**Q: Do I have to write an output style from scratch for Claude Code, or does it ship with some?**

Both options exist. An output style is a set of instructions for Claude's role, tone, and response format across a whole session, and Claude Code includes built-in ones. The built-in Concise style, for example, is for shorter responses.

When the included styles don't match what you want, you can write your own custom output style, such as one that answers every question with a diagram first. Whether built-in or custom, only one output style is active at a time, and you can switch between styles whenever you want.